"Building an AI-native revenue organization" is a guide published by Anthropic for revenue leaders. It explains how to roll out Claude across a sales organization. The guide covers three things: the setup decisions, a rollout plan in three phases, and a framework for measuring ROI, or return on investment.